The GC AI plugin for Claude, which is used to work in a GC AI legal knowledge base, has five items in its marketplace listing. One is a connector named Gc AI, which connects to app.gc.ai. The other four are ask for legal questions, organize-matter for grouping documents into a project, review-document for checking documents against a playbook, and gc-ai-analyst for running a complete legal task autonomously.